**`computer_20250124` on Claude Haiku 5.5**

The computer use tool version `computer_20250124` returns a 400 error on Claude Haiku 5.5 (`claude-haiku-5-5`). This is one of the ways code written for Claude Haiku 4.5 can break on the newer model. The replacement depends on the platform:

| Platform | Use with Claude Haiku 5.5 |
|---|---|
| Claude API | `computer_toolset_20260801` toolset |
| Google Cloud | `computer_toolset_20260801` toolset |
| Amazon Bedrock | `computer_20251124` |